**Nothing is lost when a tool result is cut short**

A shortened tool result in Claude Managed Agents does not mean the rest was discarded. For output above 100,000 characters, from a built-in agent tool or an MCP (Model Context Protocol) tool, the whole result is kept in a sandbox file, and the agent sees a truncated preview accompanied by that file's path. If the preview lacks what the agent needs, it can open the file and view everything with the `read` tool.